**Timeouts on `PostToolUse`, `PostToolUseFailure` and `SessionStart` (Claude Agent SDK)**

`PostToolUse` and `PostToolUseFailure` callbacks in the Claude Agent SDK do not cost the agent its tool result when they time out: Claude Code keeps the result and the turn continues. A `SessionStart` callback that times out counts as having returned no output, and the session proceeds with the output of any other `SessionStart` hooks. `SessionStart` can be registered as an SDK callback hook in TypeScript but not in the Python SDK.